**Capping how long a classifier runs and what it spends**

By default, a Claude Approvals classifier run gets 600 seconds and 10 US dollars. Time can be extended to 3600 seconds, but the dollar limit can't go above 10; ask for more of either and you get a warning and the maximum. Hitting one of the limits ends the run, which a condition sees as `incomplete`. You change these limits with the `time` and `cost` keys under `budget` in `def.yml`, using whole numbers. The line below allows five minutes and $5. Team and Enterprise organizations have Claude Approvals in public beta.

```yaml
budget: { time: 300, cost: 5 }
```